Claude Code 2.1.355 became the version that SSH hosts needed when Claude Desktop v19.56994.1 was released on 2026-12-22. The SSH helper did not change and stayed the same as in 19.39161.1. Administrators who installed Claude Code on their SSH hosts themselves, or who served it from their own mirror, had to add 2.1.355 before users' computers updated. Until they did, sessions on those hosts might not start.